**I run a small shop with a Shopify blog and a Discord community. Am I right that Hermoso Social Scheduler can post to those too, and isn't limited to social networks?**

Yes. Besides the social networks it covers, the Hermoso Social Scheduler plugin in the Claude marketplace can post to Google Business Profile, WordPress, Webflow, Wix, a Shopify blog, Slack, Discord and Whop. Your Shopify blog and your Discord are both among those eight destinations. The listing adds the words "where connected", so each one is available only if you have connected that account. With both connected, you could publish or schedule your own posts to the blog and to Discord through the same plugin that handles networks such as Instagram or LinkedIn.